A game studio has spare build servers with its toolchain already installed. Its infrastructure lead, Ren, wants the sandbox for the studio's Managed Agents work to be hosted on those machines, and he is checking whether the team's copy of Anthropic's command-line tool is new enough.

What Ren describes is a self-hosted sandbox, one that his team hosts itself. The `ant` CLI added support for self-hosted sandboxes in Managed Agents (CMA) in version 1.9.0, released on 2026-05-19, and that support came with sandbox helpers. Any build from 1.8.0 (2026-05-13) or before predates it, so Ren should standardize on `ant` CLI 1.9.0 or later. If the studio also wants memory in that setup, a later release is relevant: version 1.26.0 (2026-08-19) added API support for self-hosted sandbox memory.